A numeric error from Zoom's collaborative browsing SDK can be placed by category before it is looked up in detail. Code 2001 is an auth error and code 9999 is a service error. Codes 1006, 1008, 1009 and 1010 concern the PIN, while 1001, 1002, 1004, 1011, 1012, 1013, 1015, 1016 and 1017 count as session errors. This four-way grouping of Zoom Cobrowse SDK codes comes from the zoom-cobrowse-sdk skill, which ships in the partner-built Zoom plugin within the GitHub repository anthropics/knowledge-work-plugins.